`<name>@synced` is the plugin argument that identifies a Claude Code plugin synced from claude.ai. The shell commands `claude plugin enable` and `claude plugin disable` both expect this form for such a plugin: the plugin's name, then `@synced` in the position where a marketplace name would normally follow. For a synced plugin named `formatter`, the two commands look like this:

```bash
claude plugin enable formatter@synced
claude plugin disable formatter@synced
```